A marketing director needs a picture of sign-ups for a Monday meeting, and she expects that the first chart won't be the one she ends up wanting.

With Sisense MCP, the connector that links Claude to Sisense analytics, she starts by asking the business question in plain language. Sisense builds and runs the query and returns the numbers, so she writes no query herself. She can then have the result charted and refine it in conversation. The refinements include adding a filter, switching the chart type, and breaking a metric down another way.

Each turn builds on the last. After asking for sign-ups by month, she might filter to one region, then change the chart type, then split the metric by channel, without restating the whole request every time.